**Q: I'm nervous about uploading plugins in Claude for Government in case the upload silently removes existing ones. Also, can I tell when an organization has diverged from a tenant's plugin?**

Release 2026.12.07.1 of Claude for Government dealt with both worries. The **Add plugins** dialog began asking before an upload removes plugins. It also began saying why it can't upload a dropped folder, or a file that changed after you chose it. As for divergence, the **Plugins** card began showing when an organization has its own copy of a tenant's plugin, or its own settings for that plugin.